**Questions and answers on Anthropic's prompt injection defenses for Claude computer use**

These answers reflect Anthropic's May 13, 2026 guidance for the Claude 4.6 family and Claude Opus 4.7. Prompt injection refers to malicious instructions embedded in content an agent processes.

*What does Anthropic itself do?*
It works at three layers: training-time robustness, real-time classifiers and continuous red teaming. For red teaming, its security researchers probe the defenses, and the company participates in external adversarial evaluations. Anthropic said its investment in all three had continued since the initial computer use research preview, with stronger training-time defenses and more capable classifiers in each new model generation.

*How does training build resistance?*
Anthropic uses reinforcement learning. Injected content is embedded in simulated web pages and application UIs, and Claude earns reward when it correctly identifies malicious instructions and refuses to follow them. Anthropic calls the model itself the first line of defense.

*Do the built-in classifiers cover a developer's own screenshot and click tools?*
As of May 13, 2026 they did not. Requests using custom tool definitions in place of the official `computer_20251124` tool type ran without them. Anthropic said it was exploring an extension to custom computer and browser use implementations and pointed interested developers to its Prompt Injection Classifiers Interest Form.

*How can a developer see what an agent did?*
Anthropic recommends logging every action in sequence, along with a screenshot at each step, regardless of classifier use. The log helps surface anomalous behavior, allows an audit after a failure and feeds a loop that improves the system's robustness over time.